**Q: We have two Anthropic clients in one Python process, and one of them floods our traces with spans we never look at. Do I have to rip out OpenTelemetry to silence it?**

No, the Anthropic Python SDK lets you disable spans per client. Construct the noisy one with `open_telemetry=False`, and leave your registered tracer provider (the OpenTelemetry object set with `trace.set_tracer_provider(provider)`) in place for the other one.

```python
from anthropic import Anthropic

client = Anthropic()                            # emits spans once a provider is registered
quiet_client = Anthropic(open_telemetry=False)  # spans off
```

Route the Claude API calls that you don't want traced through `quiet_client`, and keep using `client` for everything else.